Before asking Claude Code to test a web app, read console logs or fill forms in Chrome, you may want to know exactly which browser tools it has. The listing lives in the MCP menu and takes three steps. Enter the `/mcp` command, pick the entry for the Claude in Chrome integration, and choose **View tools**. The entry to pick is named `claude-in-chrome`.